Running the tests for the Anthropic SDK for C# takes a single command. A contributor who has changed code in the anthropics/anthropic-sdk-csharp repository on GitHub and wants to test it uses the script that the project's contributor guide, CONTRIBUTING.md, names for this purpose:

```sh
$ ./scripts/test
```

The test script is `./scripts/test`, which sits in the same `scripts` directory as `./scripts/build`, `./scripts/format` and `./scripts/lint`.